Priya maintains internal tooling at a logistics firm and wants to see a working slash command that interviews its user, not just a toy snippet. The command-development skill in Anthropic's plugin-dev plugin, found in the GitHub repository anthropics/claude-plugins-official, has one. Its real-world example of an interactive Claude Code slash command is "Launch multi-agent swarm", taken from the multi-agent-swarm plugin.

A slash command is a Markdown file with optional YAML frontmatter at the top. This one opens with:

```markdown
---
description: Launch multi-agent swarm
allowed-tools: AskUserQuestion, Read, Write, Bash
---
```

AskUserQuestion is the tool that presents the user with multiple-choice questions while a command runs. The skill's troubleshooting advice says that when questions do not appear, the author should verify that AskUserQuestion is in `allowed-tools`. Priya can copy this frontmatter shape, listing the question tool next to Read, Write and Bash.